**Turning on fast mode for a Slack thread**

Fast mode in Slack depends on two people. An Owner has to allow it, and only then can a user enable it, one thread at a time. A Claude Code user would reach for `/fast` in the terminal, but in Claude Tag the equivalent is this message in the thread:

```text
@Claude !fast
```